Half a JSON file sits in the repository of a theatre's program-notes generator, which runs on an Azure VM. It describes which token claims to accept, but not which tenant registration they come from, which account they map to, or how long the resulting access lasts.

That file is meant to become a federation rule for Workload Identity Federation with the Claude API. Anthropic's Azure example for v2.0 tokens sets five fields beyond `name` and `match`:

```json
{
  "name": "azure-inference-worker",
  "issuer_id": "fdis_...",
  "match": {
    "audience": "<APP_ID>",
    "claims": { "oid": "9f8e7d6c-1a2b-3c4d-5e6f-...", "tid": "<TENANT_ID>" }
  },
  "target": { "type": "service_account", "service_account_id": "svac_..." },
  "workspace_id": "wrkspc_...",
  "oauth_scope": "workspace:developer",
  "token_lifetime_seconds": 600
}
```

`issuer_id` refers to the federation issuer registered for the Microsoft Entra tenant, and `target` names the service account. `workspace_id` carries a `wrkspc_...` ID, and the example's `oauth_scope` is `workspace:developer`. `token_lifetime_seconds` applies to the returned Anthropic access token, not the Entra token. These values hold in the Claude Console wizard and in the Admin API alike.